**Q: How do I send an artifact from a chat to teammates on our Claude Enterprise plan? They'll only see the artifact itself, I hope, since I uploaded a few files in that chat.**

They'll get more than the artifact. On Team and Enterprise plans, sharing an artifact made in a chat also gives viewers access to the attachments and files in that chat. Check those uploads for sensitive documents before you share.

When you're satisfied, open the artifact, click "Share," and then click "Share & copy link." These steps apply to legacy artifacts, which show "Share & copy link." The link opens for users in your organization who are signed in with their Team or Enterprise account.